**I assumed a timeout always surfaces as a failed request. How come there's a `server_timeout` stop reason?**

It exists for one kind of request. In the Claude Messages API, `stop_reason: "server_timeout"` means that the API ended the request at or before its server timeout, and only requests that enable Resumable Messages, a beta feature in which one turn can span several requests, get this value. Like other stop reasons, it arrives in a successful response. Treat that response as truncated, because its `content` holds only the complete blocks. To see whether the turn can go on, check the `type` of `stop_details.resumption`; the value `available` means that you can resume with the token in that object.